A trainee teacher has a polished lesson outline from Claude, produced while a curriculum resource library was connected. His mentor asks whether the library's publisher has approved it, and he is not sure what to say.

The honest answer is no. The listing for the Oak National Academy connector in the Claude marketplace warns that Claude's outputs are AI-generated and not endorsed by Oak. Claude can draw on Oak's content but will not always do this, so the outline may not reflect Oak material throughout.

The listing places the judgement with the user: "You are the expert and know your pupils best. As with all resources, check carefully that what you create is right for your pupils and context." The trainee's next step is to review the outline against his own class before teaching from it.